**Moving Claude Code users to a vetted plugin copy**

An organization that keeps a vetted copy of a plugin in a marketplace it manages can switch its Claude Code users over to that copy. Whether the plugin was enabled carries across, and so do the options that aren't secret. The managed setting for this is `pluginRedirects`, introduced in version 2.1.352 of Claude Code, dated December 17, 2026.